**What signal should drive autoscaling for self-hosted Managed Agents workers?**

*We run a fleet of workers for a self-hosted Claude Managed Agents environment and want to add capacity when sessions pile up. Which number tells us about the backlog?*

Watch `depth`. It comes from the work queue statistics endpoint, `GET /v1/environments/{environment_id}/work/stats` (beta), and it counts work items that are waiting for a worker to claim them. That makes it the field for scaling the worker fleet and for backlog alerts. The Go and C# SDKs spell it `Depth`.

Don't confuse it with `pending` in the same response, which covers items a worker has already claimed but hasn't acknowledged yet.